# Decision guide: sign out, remove or archive in the Anthropic TypeScript SDK

Several beta methods under `client.beta.organization` in the Anthropic TypeScript SDK end something, and each acts on a different target. Choose by what has to end. In the signatures, `{ ...params }` is the request parameters object.

**The user should be signed out.** Call `client.beta.organization.users.signOut(userID, { ...params })`. The request is POST /v1/organizations/users/{user_id}/sign_out, and the response is a `BetaOrganizationUser`.

**The user should leave the organization.** A different method does this: `client.beta.organization.users.remove(userID)`. It takes only the user ID, sends DELETE /v1/organizations/users/{user_id} and returns `UserRemoveResponse`.

**The user should leave one workspace.** Use `client.beta.organization.workspaces.members.remove(userID, { ...params })`, a DELETE on /v1/organizations/workspaces/{workspace_id}/members/{user_id} that returns `MemberRemoveResponse`. The user ID comes first here, not the workspace ID. If the membership only needs inspecting or changing, `members.retrieve` (GET) and `members.update` (POST) use the same path and first argument and return `BetaWorkspaceMember`.

**A service account should leave one workspace.** Call `client.beta.organization.workspaces.serviceAccounts.remove(serviceAccountID, { ...params })`. It sends DELETE to /v1/organizations/workspaces/{workspace_id}/service_accounts/{service_account_id} and returns `ServiceAccountRemoveResponse`. The matching `retrieve` (GET) and `update` (POST) also lead with the service account ID, and they return `BetaServiceAccountWorkspaceMember`.

**The workspace itself is finished.** No delete method exists on `client.beta.organization.workspaces`, whose methods are create, retrieve, update, list and archive. Call `client.beta.organization.workspaces.archive(workspaceID, { ...params })`, which posts to /v1/organizations/workspaces/{workspace_id}/archive and returns a `BetaWorkspace`.

| Goal | Method under `client.beta.organization` | HTTP | First argument |
|---|---|---|---|
| Sign a user out | `users.signOut` | POST | user ID |
| Remove from the organization | `users.remove` | DELETE | user ID |
| Remove a user from a workspace | `workspaces.members.remove` | DELETE | user ID |
| Remove a service account from a workspace | `workspaces.serviceAccounts.remove` | DELETE | service account ID |
| Archive a workspace | `workspaces.archive` | POST | workspace ID |